**Copying on Kubernetes: cost and prerequisite**

Copying is the part of the preview Files API that moves files in and out of self-hosted Claude Managed Agents sandboxes. On Kubernetes it runs in an extra container in each sandbox pod, adding 0.5 CPU and 128 MiB of memory to the pod's limits. It has a prerequisite: all sandbox images, your own included, must be built with the scripts and `ant` version in your release's archive before copying is turned on. An earlier image leaves new sandbox pods unable to run any session.